**I trimmed our Claude API prompt and the cost per task didn't go up. Since the bill is fine, the responses should be fine too, correct?**

Those are separate questions. "Adds no cost" describes dollars and says nothing about what the model answers, so a shorter prompt that costs no more can still change the output. Before the change is checked, the strongest description any such change can earn is "least likely to change the answers", and that phrase should come with a note on what would check it. The check is your project's eval, the set of test tasks that scores answer quality. If you have no eval, treat the trimmed prompt as a proposal and label any timings "quality not checked".